An author of an MCPB bundle (a packaged local MCP server) can shape each install-time input in several ways under manifest schema v0.4. Holding up installation until a value is supplied takes `"required": true`. Accepting an array of values takes `"multiple": true`. Bounding an input of `type: "number"` uses `min` and `max`, as in `"min": 1` and `"max": 500`. Pre-filling uses `default`, which can reference the user's home directory:

```json
"default": "${HOME}/Documents"
```

All of these are optional properties of a field in the `user_config` block.